**I figured a parent-level usage report reflects whichever organizations were linked during the dates I query. Our totals don't match that. Why?**

Membership is evaluated when you send the request, not during the queried period. A report across a parent organization from the Usage and Cost Analytics API (beta) covers the child organizations linked under the parent at that moment. That has two effects:

- A child that joined recently contributes its usage from before it joined.
- An organization that has since left is dropped entirely, including usage from while it was linked.

One more exclusion is silent. Child organizations with HIPAA readiness enabled are left out of the report, and the response contains no indication that they were skipped.